**Keep or remove? Citation data when upgrading the Claude API version**

Three kinds of citation data can be in a Messages request, and API version `2026-10-21` rejects only one. Citations on Claude's earlier replies, resent as `assistant` text, are fine. The `"citations": {"enabled": true}` option on documents and search results is fine as well. What causes a 400 error is a `user` message holding a `text` block with a non-empty `citations` array, whether at the top level or within a `search_result` block.